BioNeMo NIM connections made in the Claude Science desktop app, which has closed, don't come over to Claude. For people who used them and now work with Claude Science in Claude, a new plugin for NVIDIA BioNeMo NIM is available in the Claude Directory.